A compliance officer at a Medicare plan asks how current the screening's picture of provider standing can be: who may order services, who was revoked, who opted out, who owns a facility.

The fraud-detection skill in Anthropic's anthropics/healthcare repository pulls four provider-status datasets from the data.cms.gov DCAT catalog, CMS's machine-readable dataset listing, under the fetch kind `cms-catalog`. Each has its own detector and cadence:

- `order_and_referring`: providers eligible to order or refer, detector D9, weekly.
- `revoked_providers`: revoked Medicare suppliers, detector D10, monthly.
- `opt_out`: opt-out affidavits, detector D14, quarterly.
- `owners_*`: facility ownership for HHA, hospice, SNF and hospital facilities, detector D18, monthly.

Ordering eligibility has the shortest cycle of the four and opt-out affidavits the longest, so freshness differs by question.